# Scheduled tasks in Claude Cowork: an introduction

A scheduled task in Claude Cowork is recurring work that a person describes a single time and Claude then delivers on a schedule. A morning briefing and a Friday report are typical cases. The same task can also be run on demand.

**Who has the feature.** Every paid plan includes scheduled tasks: Pro, Max, Ultra, Team, and Enterprise. Two conditions apply to the legacy interface, recognizable by a message box showing **Chat** and **Cowork**. There, scheduled tasks on web and mobile are in beta for Team plans, and on Enterprise plans an owner must first enable Cowork on web and mobile.

**What tasks draw on.** Connected tools, skills, and installed plugins are all available to a scheduled task. Five kinds of work are common:

- daily briefings covering the last 24 hours of messages, emails, or calendar events from connected apps like Gmail or Slack
- weekly reports that pull data from Google Drive, spreadsheets, or connected tools into a formatted summary
- recurring research on topics, competitors, or industry news
- periodic sorting, cleanup, or processing of files in a chosen folder
- status updates or standup summaries built from connected project management tools

**Where the work happens.** Each task runs as a session of its own, and its results can be reviewed like those of any other task. A cloud task keeps to its schedule while the computer is asleep or off, or Claude Desktop is closed, and it works with the person's connectors and the files saved to their Claude account. A task that uses a folder, or has **Require this computer** switched on, runs only when the computer is awake and Claude Desktop is open.